**Buying time until old clients can reconnect**

A brewery's floor tablets follow an agent that reconciles batch records, and the agent sometimes produces nothing visible for a quarter of an hour. The tablet app can't be updated until next month, but the server moves from self-hosted Claude Managed Agents 0.16.0 to 0.20.0 this weekend.

Releases after 0.16.0 began closing an event stream, the connection that delivers a session's events, once it has gone 10 minutes without an event. The client receives no error, and the turn might still be running.

The lasting fix belongs in the tablet app, which must reconnect and list past events. Until that version ships, the operator raises `limits.event_stream_idle_timeout` so that quiet streams stay open longer. This setting addresses idle closing. A separate rule from releases after 0.17.0 closes streams 1 minute after a single sign-on token expires.